Zingage is an AI agent platform for home-based care that uses Claude as its reasoning layer and automates the operational back office of home care agencies. In Anthropic's case study of the company, the change that Zingage's agency customers report most consistently is an operational one. Their teams stop firefighting and start planning, and the case study describes this as a move from reactive work to strategic work.